**Giving a Claude Code mod test more time or custom configuration**

Some tests for a Claude Code mod need a longer timeout, and others need the mod to load with particular configuration values. Both are set per test in the `claude-code/testing` kit by placing an object after the name and before the async body. The fields are `timeoutMs` for time and `options` for configuration, plus a `plugins` array used for testing a policy mod. That object is the second argument to `test()`.

```typescript
test('runs with custom settings', { options: { greeting: 'yo' }, timeoutMs: 10000 }, async ($, on) => {
  // test body
})
```